**Our Claude Sonnet 5.5 config has `between_tools` in it. One minor version up to 5.6 shouldn't touch that, right?**

It does. `thinking={"type": "between_tools"}` is how Claude Sonnet 5.5 turns thinking off, and Claude Sonnet 5.6 doesn't allow thinking to be off. The Messages API answers with a 400 `invalid_request_error`:

```text
"thinking.type.between_tools" is not supported for this model. Use "thinking.type.adaptive" and to minimize thinking, set "output_config.effort" to "low".
```

The message contains the fix. Change the type to `"adaptive"`, where the model determines when and how much to think, or drop the field. Then set `output_config={"effort": "low"}` (Python syntax) to keep thinking to a minimum. Thinking uses output tokens, so raise `max_tokens` in the same edit.